Recomputing a run's cost takes its recorded token counts and three rates per million tokens: $2 USD for input, $10 USD for output, and $0.10 USD for tokens read from the prompt cache. Using $0.20 USD for the last rate would give the wrong total, because that was the launch price and Anthropic used the current one. This pricing applies to the Claude Sonnet 5.5 figures from Anthropic's September 24, 2026, Claude Platform benchmark runs. Other Claude models have their own cache-read prices.